An IT administrator runs Claude Desktop for a warehouse company as a third-party deployment. Staff can now allow websites in the app's built-in browser to reach the local network, and he wants to keep those sites away from the label printers on the warehouse floor. He also asks whether the same control covers programs running on each employee's machine.

For the printers, the setting he needs is `builtinBrowserBlockedDomains`. Admins on third-party deployments of Claude Desktop can use it to block devices on the network. It has a limit: it does not block local apps, meaning apps on the user's own computer. When an HTTPS site first tries to reach such an app, the built-in browser asks the user, who decides whether to allow it, and the choice stays in the per-site Local network access setting in the browser's menu.